Marta buys ceramic tiles from suppliers abroad for her small shop, and she already uses Claude to draft emails to those suppliers. She wonders whether there is an add-on for Claude that deals with freight itself.

There is one. Flexport has a listing as a plugin in the Claude marketplace, found at claude.com/marketplace/plugins/flexport. The listing carries the tagline "Make global trade so easy that there will be more of it." To get it, Marta opens that page and selects the "Add to Claude" option, which opens in a new tab.

The same page names the 16 tools that the Flexport plugin contains, including `track_shipment` and `rates_request_rate`, so she can look through the list before she decides to add it.